**The skill passed. Safe to trust it?**

Not on that result alone. In Claude Desktop on third-party (3P), a **Pass** from skill scanning means that the scan found no sign that the skill or plugin is malicious. It doesn't guarantee safety. A model performs the scan, and a program can read a file differently from the way that model read it. Some content also isn't examined at all: the scan skips certain files by name, such as PNG and JPEG images and PDFs in a skill, and it can't open files such as Office documents and databases. Direct edits to the files on disk aren't scanned either.